**When a job dies without printing anything**

A background job can crash and leave no output behind. The application still has to write something when it reports that crash to Claude through the Messages API, because an error result needs non-empty text as its `content`. A short sentence such as "The job exited with no output" is enough to meet the rule. Content that isn't text doesn't meet it. This holds for both ways of marking an error on a `tool_result` block: `is_error: true` and the equivalent `status: "failed"`.